To speed up a veterinary clinic's appointment assistant, a developer cut its Claude API prompt in half. Replies got quicker, but the assistant stopped treating "limping since this morning" as a same-day booking. That rule had been in one of the deleted sentences, and she had assumed it was obvious.

Trimming a prompt does reduce latency, since fewer tokens to process means a faster response. The goal is to be clear but concise: convey the intent, and remove unnecessary details and redundant information. The limit is that Claude lacks context on the developer's use case and might not make the intended inferences if instructions are unclear.

Her fix is to restore the same-day rule in one direct sentence. The cuts should stay where the prompt said the same thing twice or described things that have no bearing on booking.